**How to make a first edit with the Flint plugin**

The Flint plugin from the Claude plugin marketplace edits websites managed by Flint, an AI website builder. These steps go from installation to a finished edit.

**1. Authenticate.** Once the plugin is installed, run this command and select "Authenticate" for Flint:

```
/mcp
```

**2. Ask for a change.** There are two ways to make a request after authenticating. One is to use the plugin's skill directly, by typing its command, `/flint:edit-site`, followed by the request. The plugin's marketplace listing gives this example:

```
/flint:edit-site Add a pricing page with three tiers to my site
```

The other way is to ask conversationally, with no command in front. The listing's examples include these two:

```
Update the hero section to say 'Welcome to the Future'
```

```
Add a contact form with name, email, and message fields
```

**3. Let the agents work.** The changes to a Flint-managed site are made by background agents that the plugin runs. The plugin also monitors their progress.

**4. Open the preview.** Preview links come back from the plugin when the edits are complete.

**5. Publish.** Publishing can be requested in plain words as well. The listing's example is three words long:

```
Publish my site
```